A message thread on the Claude API can fail silently. Normally each continue, meaning a call after the conversation's first, sends only new messages. When a continue can't go on, the whole conversation is sent again, and the result is slower than using no thread at all. An SDK helper may perform that resend, or drop the thread, without any error reaching the application code.